# Worked example: switching Publishing off and on again in a Claude Team organization

A company on the Claude Team plan had **Share with organization**, the older way for users to share skills with everyone, turned on. Its **Publishing** setting, which controls user submissions to the organization library, therefore started as "Open." Had **Share with organization** already been off, Publishing would have defaulted to "Off."

The owner opens **Organization settings > Plugins & skills**, selects the "Policy" tab and sets Publishing to "Off." Users lose the "Publish to org" button. Nothing is deleted, but different items are affected differently:

- **A plugin already published to the library** stays there until an owner removes it.
- **A skill that Priya shared with the whole organization under the older setting** becomes hidden from everyone but Priya, its author.
- **A skill that Tomás shared with two specific colleagues** is unaffected, as a share with a specific group would be.
- **A publish that Lena had in progress** is stopped.

A week later the owner selects "Requires review." Priya's organization-wide share becomes visible to everyone again, and it does so without going through review. Choosing "Open" would have had the same effect on it. The exception is any skill that failed a security scan, which stays blocked. Lena's interrupted publish does not finish by itself, so she has to publish the item again.